**What do I need installed before running Windows-MCP?**

Windows-MCP, the MCP server that enables Claude to interact with the Windows operating system, has two minimum requirements in its Claude marketplace listing. One is Python 3.13+, meaning version 3.13 or later. The other is the UV package manager. For UV, the listing gives this install command:

```
curl -LsSf https://astral.sh/uv/install.sh | sh
```

The command installs UV itself by fetching the install script from astral.sh and passing it to `sh`. A Python version older than 3.13 falls below the stated minimum.